**Q: A colleague told me that once I answer a review case through Claude's beta Compliance API, the answer is final and the case stays shut. True?**

Your colleague is right. The Respond to Review Case endpoint in the Claude platform's beta Compliance API sends your conclusion on a review case:

```
POST /v1/compliance/review/cases/{case_id}/respond
```

A response closes the case, and a closed case can't be reopened. Because the close is permanent, settle your conclusion before making the call. If you want to look at the case again first, read it with `GET /v1/compliance/review/cases/{case_id}`, the Get Review Case endpoint.